# How to give a project its own MCP Inspector state

By default the MCP Inspector keeps its catalog, client config and TUI log under `~/.mcp-inspector`. A few environment variables redirect its files so that one project's state stays apart from another's.

```bash
export MCP_CATALOG_PATH="$PWD/.inspector/mcp.json"
export MCP_STORAGE_DIR="$PWD/.inspector/storage"
export MCP_CLIENT_CONFIG_PATH="$PWD/.inspector/storage/client.json"
export MCP_INSPECTOR_LOG_DIR="$PWD/.inspector"
mcp-inspector --tui
```

1. **Move the server list.** `MCP_CATALOG_PATH` stands in for `--catalog`, the Inspector's writable list of servers. The web client, CLI, TUI and `mcpdo` (the separate, experimental connection client) all read it, and all ignore it once `--config` is passed. While it is exported, the web client and TUI reject an ad-hoc target, meaning a server named directly as a command or URL. The CLI skips the variable in that case, so one-off CLI calls keep working.

2. **Move tokens and secrets.** `MCP_STORAGE_DIR`, read by the same four programs, places `oauth.json` and `secrets.json` in the directory you name. To relocate only the OAuth state file, set `MCP_INSPECTOR_OAUTH_STATE_PATH`, which outranks `MCP_STORAGE_DIR` and is read by the CLI, TUI and `mcpdo`.

3. **Point at a client config.** `MCP_CLIENT_CONFIG_PATH` is the fallback for the CLI and TUI flag `--client-config <path>`, whose default is `~/.mcp-inspector/storage/client.json`. `mcpdo` reads the variable as well. For a single run, `--client-id`, `--client-secret` and `--client-metadata-url` override the file, and none of the three has an environment variable.

4. **Move the TUI log.** `MCP_INSPECTOR_LOG_DIR` sets the directory of `auth.log`. Its verbosity comes from `LOG_LEVEL`, a pino level name that is `info` unless changed. Both variables affect the TUI alone.